"How many studies will we need?" a project manager asks about a new-dose version of an approved drug. Anthropic's clinical-trial-protocol skill, published in the anthropics/healthcare GitHub repository, treats such a product under the 505(b)(2) pathway for modified approved products, and its answer is that the clinical data required varies based on the change.

According to the skill, the application may leverage the safety and efficacy data of the Reference Listed Drug (RLD), the already approved product, for some aspects. It typically requires 1 pivotal trial plus bridging studies. The skill's examples are BA/BE (bioavailability/bioequivalence) studies, dose-ranging studies, and pharmacokinetics (PK) in a new population. Because the figure is only typical and depends on the change, the skill also has Claude check Drugs@FDA for bridging designs in precedent applications. Its output is not regulatory advice.